The Lens Studio AI extension for Claude is a tool for creating Lenses for Snapchat and Spectacles through natural language. Its Claude marketplace listing says that it can build complete Lenses from text descriptions. The listing also says that the extension lets a user manipulate scene objects, components, and assets conversationally.